**`query()` took my prompt as an argument. I created a Claude Managed Agents session and can't see where the question goes.**

It travels separately, as an event. In Claude Managed Agents (beta), `client.beta.sessions.create(...)` takes the place of the Claude Agent SDK's `query(...)` and `async with ClaudeSDKClient(...)`. The same operation is `POST /v1/sessions` with curl and `ant beta:sessions create` in the CLI. The Python call below passes only an agent and an environment, and the prompt follows as a `user.message` event:

```python
session = client.beta.sessions.create(
    agent={"type": "agent", "id": agent.id, "version": agent.version},
    environment_id=environment.id,
)

with client.beta.sessions.events.stream(session.id) as stream:
    client.beta.sessions.events.send(
        session.id,
        events=[
            {
                "type": "user.message",
                "content": [{"type": "text", "text": "What's the weather in Tokyo?"}],
            }
        ],
    )
```

The agent's replies arrive on `stream` as `agent.message` events.